`anthropic.NewClient` in the Anthropic Go SDK v2 accepts one credential option, chosen from `option.WithAPIKey`, `option.WithAuthToken`, `option.WithConfig`, `option.WithProfile` and `option.WithFederationTokenProvider`. Passing two is an error. Because `NewClient` has no error return value, the failure appears on every Claude API request the client makes.

```go
// v1 sent the API key and logged a warning; in v2 every request fails
client := anthropic.NewClient(
	option.WithAPIKey(apiKey),
	option.WithProfile("work"),
)
```

```go
// v2
client := anthropic.NewClient(option.WithAPIKey(apiKey))
```